**Glossary for reading the Claude Opus 4.8 specifications**

**Adaptive thinking.** A mode in which the model decides how much to think, with the effort parameter steering that decision. Claude Opus 4.8 and Claude Haiku 5.5 carry the label "Adaptive". Claude Fable 5.2, Claude Opus 5.6 and Claude Sonnet 5.6 carry "Adaptive (always on)".

**Context window.** For Claude Opus 4.8 this is 1M tokens, which corresponds to roughly 555k words or 2.5M Unicode characters.

**Default effort.** The value that the effort parameter takes on the Claude API when a request leaves it unset. It is `high` for Claude Opus 4.8 and Claude Fable 5.2, and `medium` for Claude Opus 5.6, Claude Sonnet 5.6 and Claude Haiku 5.5. When a model is listed with no default effort, it does not support the parameter.

**Extended thinking.** The manual mode of earlier Claude models, controlled through `budget_tokens`. It is distinct from adaptive thinking.

**Input → output.** The kinds of content a model reads and writes. Claude Opus 4.8 reads text and images and writes text.

**Reliable knowledge cutoff.** The date through which a model's knowledge is most extensive and reliable. Claude Opus 4.8 has Jan 2026. Claude Fable 5.2 and Claude Haiku 5.5 have Jun 2026, and Claude Opus 5.6 and Claude Sonnet 5.6 have Oct 2026.

**Tokenizer.** The component that turns text into tokens, and so determines how many words fit in a window. The current one arrived with Claude Opus 4.7. Models released before it fit about 750k words in 1M tokens, against roughly 555k today. Anthropic also gives roughly 150k words as the size of 200k tokens, a figure that matches the older ratio.

**Training data cutoff.** A date listed separately from the reliable knowledge cutoff. For Claude Opus 4.8 both are Jan 2026.